The Postman connector is a listing in the Claude marketplace whose one-line description reads "Give API context to your coding agents". Its page carries an "Add to Claude" link, which opens in a new tab and is how the connector is added to Claude from the listing. Below the description, the listing names the connector's tools for Postman collections, folders, requests, responses, environments and workspaces.